**Need a smoke test for secret substitution on self-hosted Claude Managed Agents. What's the simplest real request?**

Call GitHub's user endpoint from inside a session. Set up an environment variable credential named `GITHUB_TOKEN` that lists `api.github.com`, create a session with that credential's vault, and ask the agent to run:

```bash
curl -sS -H "Authorization: Bearer $GITHUB_TOKEN" https://api.github.com/user
```

In the sandbox, `$GITHUB_TOKEN` is only a placeholder starting with `cma_ph_`. If the output is the profile of the GitHub account that owns the token, then the egress gateway (the proxy that sandboxes use to reach the internet) replaced the placeholder with the real token on the way out. The session has to be created with the vault that holds the credential, and `api.github.com` must be on the server's `egress.allowed_hostnames` list.